**Troubleshooting: long Bash commands fail with `unexpected EOF` in Claude Code on Windows**

*Symptom.* On a Windows machine that an organization manages, Claude Code runs a long command through its Bash tool, and the output shows a syntax error such as `unexpected EOF while looking for matching`.

*Likely cause.* Check whether the organization's managed settings, meaning the settings that administrators deploy, contain this key:

```json
{
  "disableWindowsBashCommandSplit": true
}
```

On Windows, Claude Code can split a long Bash command into several arguments on the Git Bash command line, and Git Bash reassembles the pieces before it runs the command. The key's default of `false` leaves that split alone. A value of `true` makes Claude Code pass the long command as one argument, and in that form the command can be cut short. Commands of about 7,000 characters or more are at risk, and so are shorter commands that contain many quotes. A truncated command usually fails with a syntax error of the kind shown above.

*Why the key exists.* Some endpoint security tools match text in process command lines. Such a tool can miss text in a split command, for example a string that begins in one argument and ends in the next. Administrators who run these tools set the key to `true` to keep the command in a single argument.

*Fix.* The developer asks Claude to break the long command into shorter commands. The key is a Boolean that is allowed only in managed settings, so user, project and local settings files are not valid places for it. It requires Claude Code v2.1.319 or later.